**No icon to hold the panel open on a calendar event**

An executive assistant opens a meeting in her calendar, opens Claude beside it, and looks for the control that normally keeps the panel in place. It is not there.

In Claude for Outlook, the add-in that brings Claude into Outlook, that control is the pin icon at the top of the Claude pane, and it is not offered everywhere. Microsoft states that pinning is available in Outlook on the web, in new and classic Outlook on Windows, and in Outlook on Mac. It is not available in Outlook.com, nor for appointments and meetings.

Her meeting falls under that exception. Where there is no pin, she should stay on the same email or event until Claude finishes, since an unpinned pane can close or reload when the selection changes, which stops Claude.